**What columns will I get from the Compliance API's organization users call?**

*Creating a table before I run it. Also curious about ordering and page size.*

`GET /v1/compliance/organizations/{org_uuid}/users` returns the active members of one organization. Each record in `data` has five fields:

```json
{
  "id": "user_01WxYzAbCdEfGhJkMnPqRsTu",
  "full_name": "Priya Sharma",
  "email": "priya@example.com",
  "organization_role": "admin",
  "created_at": "2025-06-01T10:00:00Z"
}
```

Rows are sorted by the date the person joined the organization, earliest first. The list is paginated: set the size with `limit` (for example `limit=500`), and when `has_more` is `true`, pass `next_page` back unchanged as `page`. Your Compliance Access Key needs `read:compliance_user_data` for this call and receives 403 Forbidden without it. Removed users are not included.